The docx skill in the resume-generator demo (anthropics/claude-agent-sdk-demos) suggests several ways to organize batches of tracked changes. Batches can follow document sections, as in "Batch 1: Section 2 amendments". They can follow change type, such as "Date corrections" or "Party name changes". They can be ordered by complexity, starting with simple text replacements and moving on to complex structural changes. They can also run sequentially by proximity, for example "Batch 1: Pages 1-3" and "Batch 2: Pages 4-6".